# Self-Test: True or False on the Anthropic C# SDK

Decide on each statement about the official C# SDK for the Claude API before reading the verdict.

**1. "`BetaRequestMcpServerUrlDefinition` is imported from `Anthropic.Models.Beta`."**
False. It is a beta-endpoint type, so its home is `Anthropic.Models.Beta.Messages`, alongside `BetaMessage`, the `BetaTool*` classes, `Speed`, the beta `MessageCreateParams`, and the configs for context editing and compaction. `Anthropic.Models.Beta` contains the shared beta constants.

**2. "Batch API types are in `Anthropic.Models.Batches`."**
False. The path includes `Messages`: the correct namespace is `Anthropic.Models.Messages.Batches`.

**3. "The Files API is called through `client.Files`."**
True. The types that go with those calls are in `Anthropic.Models.Files`, directly under `Models`.

**4. "Managed Agents cannot be used from C#."**
False. The Anthropic C# SDK supports Managed Agents, with the condition that the support is in beta.

**5. "The Bedrock client class is `AnthropicBedrockMantleClient`."**
True. It is defined in `Anthropic.Bedrock`.

**6. "The platform clients come in one package."**
False. They ship as separate NuGet packages. Besides the Bedrock client, the set consists of `AnthropicVertexClient` (`Anthropic.Vertex`), `AnthropicFoundryClient` (`Anthropic.Foundry`) and `AnthropicAwsClient` (`Anthropic.Aws`).

**7. "Importing `Anthropic.Models.Files` also brings in the Batch API types."**
False. Files and batches are kept in different namespaces, and a C# file that uses both APIs needs two lines:

```csharp
using Anthropic.Models.Files;
using Anthropic.Models.Messages.Batches;
```